A documentary studio's tool drafts long narration scripts with Claude in several legs, each one picking up where the last stopped. During leg three the office network fails, and the developer is unsure whether to start over, paste in the partial text, or hunt for some new handle.

The tool's requests enable Resumable Messages, a beta feature of the Messages API, so the answer is short: send the failed request again with the same resumption token that it carried the first time.

A resumption token is the value that lets a stopped stream be resumed. It is delivered in the `message_delta` event of a stream, for example one that ended at `max_tokens` or the server timeout, and only requests that enable the beta have this path. In practice the tool should read the token from `message_delta` and hold on to it so a failed resuming request can be repeated.